Budgeting for a Claude API request that reasons before replying takes only the model's two usual token prices, because the reasoning is charged at the output price. If Claude reasons for 1,000 tokens and then answers in 200, all 1,200 are billed as output, even when none of the reasoning appears in the response. Producing the summary of that reasoning is free. The feature is called thinking, and no separate rate exists for it.